Two weeks before launch, the chat widget for a bike shop's repair estimates runs on a loop that splits Claude's raw response bytes on newlines and guesses where each piece of text begins. Its developer wonders whether everyone has to write this plumbing.

Most projects don't have to. Setting `"stream": true` on a Messages API request delivers the reply as server-sent events (SSE), and Anthropic recommends using a client SDK for this streaming mode. The Python and TypeScript SDKs offer several ways to stream, Python supports both sync and async streams, and the PHP SDK streams through `createStream()`.

A direct API integration remains possible, but then the shop's own code has to parse and handle every event: `message_start`, the content block events, `message_delta`, `message_stop` and any `ping` events in between.